**Q: I expected one row per model when listing Claude rate limits, but I get fewer rows than models, plus some rows with no models at all. What am I looking at?**

Each entry in a Rate Limits API response is one rate limit group, not one model. Model limits are grouped so that several model versions share a single set of limits. One entry might list both `claude-opus-5-5` and `claude-opus-5-6`, meaning both count against the same limits.

The rows without models are the other groups, which cover the Message Batches API and the web search tool. If you want only one kind, pass the `group_type` query parameter, which restricts the list to a single group type.